**How does a vault credential get linked to my agent's MCP server?**

*I'm wiring up a Managed Agents agent in Terraform and I have a vault credential for its MCP server. I guessed they were paired by name, so I named them alike. Is that enough?*

Names aren't used for the pairing. The Claude API matches a vault credential to an agent's MCP server by URL alone. In the Anthropic Terraform provider (in beta), that means the `mcp_server_url` argument on your `anthropic_beta_vault_credential` has to be the same URL as the one in the agent's `mcp_servers` entry. Compare the two values directly, and when you change the URL in one place, change it in the other so that they stay the same.